The assets table in `THREAT_MODEL.md` changed after the owner interview in the sample run of the Claude Cookbook vulnerability detection agent (April 22, 2026; Python Claude Agent SDK, `claude-opus-4-7`). For the demo tool `canary`, the refined model added two high-sensitivity assets. One was the invoking user's account, including the home directory, SSH keys, browser profile and cloud tokens. The other was host integrity, meaning user-writable persistence locations such as crontab, `~/.bashrc` and `~/.config/systemd/user`. The input file was marked low sensitivity as data but the primary attack vector.